Latency reduction for a Claude API application, meaning work that shortens the time the model needs to process a prompt and respond, belongs after prompt engineering. Anthropic recommends first building a prompt that works well with no constraints on the model or the prompt, and only then trying speed strategies. Reducing latency prematurely might keep a developer from discovering what top performance looks like.